**Grouping related values into one Claude tool argument**

How often a meeting repeats and how many times it does so belong together, so a tool for the Claude API can accept them as one sub-object. In JSON Schema, the property is given the object type and an inner set of properties:

```python
{"type": "object", "properties": {"frequency": {"enum": ["daily", "weekly", "monthly"]}, "count": {"type": "integer", "minimum": 1}}}
```

The first inner value has three allowed choices, and the second is a whole number no lower than 1. The tutorial "Build a tool-using agent" assigns this shape to `recurrence`, a non-mandatory field in the `input_schema` of `create_calendar_event`.